Anthropic's Enterprise AI Transformation Guide for Retail recommends two rhythms for monitoring the success metrics of an AI pilot. Teams should track the metrics weekly to catch issues early and review them monthly to identify trends. The guide also tells retailers to adjust their approach based on data rather than assumptions, and it says this practice creates accountability while building confidence in AI initiatives.